A new team needs its own Claude Platform workspace with an agent and a vault inside it, all declared in Terraform. Plan on two configurations applied in order: the first makes the workspace, and the second manages the Managed Agents resources using a credential that acts in that workspace. Merging them into a single `terraform apply` isn't possible with Anthropic's beta provider. The cause is its sign-in order: authentication happens before planning, and the workspace is determined by the credential.